**Q: I did an interview with Anthropic Interviewer a while back. Does it handle personal data, and is there one explanation that covers everybody?**

Anthropic Interviewer, the Claude-powered research survey tool on the Claude Free, Pro and Max plans, does process personal data. Anthropic explains this in two separate descriptions, divided by when the interview was completed:

- One covers the personal data that Anthropic Interviewer processes for interviews completed after March 23, 2026.
- The other covers the personal data that it may have processed for interviews completed in December 2025.

Check the date on which you finished your interview, then read the description for that period. Both are linked from the Anthropic Privacy Center article "How does Anthropic Interviewer collect and use my data?"